A reviewer who is handed a flagged NDA should be able to grasp the key points quickly, so the routing for YELLOW and RED agreements comes with a short issue summary. Where an organization has defined routing rules, the routing also names the person or role who should do the review. Where it has a standard form NDA, that form is recommended as a counterproposal for agreements rated RED, the class needing full legal review. Claude receives these instructions from `triage-nda`, the NDA pre-screening skill in the Legal plugin of Anthropic's knowledge-work-plugins repository.